`/usage-credits` is one way to deal with a usage-credits spend limit hit in Claude Code, and its role depends on the plan. On Pro, Max, and Ultra, run it, or increase your monthly spend limit in **Settings > Usage** on claude.ai. On Team and Enterprise, it sends your admin a request to raise the limit. Team and Enterprise users who manage billing can increase the limit themselves in **Organization settings > Usage**.